A data analyst named Hana lets a sandboxed script read from a documentation site and wonders whether she must also list the site among the generally permitted domains. In Anthropic's Sandbox Runtime (srt), she does not: a host in `network.allowRead` or `network.allowWrite` needs no `allowedDomains` entry.

```json
{
  "network": {
    "allowedDomains": [],
    "deniedDomains": [],
    "tlsTerminate": {},
    "allowRead": ["docs.example.com"]
  }
}
```

Two conditions remain. Masked credentials still go by `allowedDomains`, not by the request-rule lists. And a request to the host that neither `allowRead` nor `allowWrite` covers is asked about, whatever `allowedDomains` says. A read in srt is a `GET` or `HEAD` with no body and anything else is a write, so a `POST` from Hana's script to `docs.example.com` is asked about even if she later adds the host to `allowedDomains`.